# Design note: depending on the Anthropic Rust SDK

**Context.** Our service calls the Claude API through the `anthropic` crate, Anthropic's Rust client library, which `cargo add anthropic` installs. This note records what we can expect from upgrades and which features we build.

**Release status.** The SDK is a public beta. It is pre-release software licensed under Apache 2.0, and breaking changes may force updates to our code. The license covers the library, while use of the Claude API is governed by our agreement with Anthropic.

**Versioning.** The crate follows SemVer as Cargo defines it, with one exception: items in `beta` modules may change in a minor release. We review minor upgrades for any `beta` item that we use.

**Compiler.** The minimum Rust version rises only in a minor release and only to a compiler that is at least six months old, and the changelog announces the rise three months ahead. A security fix may shorten both periods. Pre-releases are exempt, so we don't count on that notice for a pre-release version.

**Features.** We don't call the Managed Agents methods of `client.beta()` (`agents`, `sessions`, `environments`, `deployments`, `deployment_runs`, `vaults`, `memory_stores`, `dreams`, `tunnels`). The `managed-agents` feature that enables them is a default, and disabling it lowers build time and build memory:

```sh
cargo add anthropic --no-default-features --features rustls,log
```

**Effects on other dependencies.** Cargo unifies features across a build, so keeping `log` also affects our other dependencies. The same holds for serde_json's `preserve_order` and `float_roundtrip`, which the crate always enables and which our feature list can't remove.